**Completing a plugin skill without typing the plugin prefix in Claude Code**

You don't need to begin with the plugin's name to reach one of its skills through command completion in Claude Code. Enter `/deploy`, and a skill called `myplugin:deploy-app` turns up among the matches. Accepting it puts the complete `/myplugin:deploy-app` into your prompt. This works because a plugin skill also matches on its bare name, the part after the plugin prefix.